`matter-briefing`, a litigation-legal skill in Anthropic's claude-for-legal repository, lists three things it does not do. It does not predict outcomes, since the risk rating is "a captured judgment, not a forecast." It does not recommend strategy; it surfaces questions, and counsel answers them. And it does not re-triage a matter, because the skill reads and doesn't write. A user who wants to re-triage does so through `/matter-update` with field changes.